**Which web fetch URL sources have `only` and `except`**

Two of the URL source blocks in a Managed Agents agent's `web_fetch` configuration have four options, and one has two. In the Anthropic Terraform provider's `anthropic_beta_agent` data source, `client_tool_results` and `server_tool_results` each expose `all`, `except`, `none` and `only`, where `only` and `except` hold a list of tools. The block limited to `all` or `none` is `user_input`. All three are read-only and sit under `tools.agent_toolset_20260401.configs.web_fetch.url_sources`. The provider is beta pre-release software.

```
client_tool_results:  all, except, none, only
server_tool_results:  all, except, none, only
user_input:           all, none
```